Seeing `risk_detection.serve stays off` at startup points to how a self-hosted Claude Managed Agents server handles tenants and workspaces. The server logs it when it is set up for several tenants, or set up to reject calls that have no workspace. Risk detection is off in either arrangement, so the console doesn't show it. A separate deployment choice has the same effect on the feature: risk detection is also off when you use your own authorization service.